**Reading a lock icon, a gray tool, or a missing connector in Claude Enterprise**

A lock icon next to a connector tool means it's usable, but Claude will request confirmation for every call in chats and in tasks the member starts; the cap is "Always ask." Gray text with "This tool is not enabled for your role. Contact your administrator." signals a single blocked tool on a connector that remains visible. When the entire connector is absent from the menu, it may be blocked for the member's role. These are the visible effects of connector permissions for Enterprise members set to "Custom."